A reviewer working through a commit in an HTML playground sees its hash, message and author/date on one side and the files, hunks, line numbers and +/- indicators next to them. Every comment written so far appears, formatted for the prompt, in a panel that stays fixed at bottom-right and carries a "Copy All" button. That arrangement comes from the diff review template of the playground skill, published in the anthropics/claude-plugins-official repository.